Two things are worth checking when a Zoom Virtual Agent campaign fails to appear despite being configured. One is the style/config API, whose network responses should be validated. The other matters for apps that use an Android or iOS WebView, an embedded web view, where mobile needs to be confirmed as part of the campaign targeting. Both checks come from the Zoom plugin's troubleshooting page "Common Drift and Breaks", under the heading "Campaign Configured but Not Showing".